A freelance data analyst is building a small tool that sorts survey answers with Claude in Amazon Bedrock. Nothing is broken, but he has a how-do-other-people-handle-this question, and he would rather hear from fellow users than open a formal case. So far he has been pasting his question into general chat groups where few people know his setup.

AWS re:Post fits what he wants. It is the place for community-based support for Claude in Amazon Bedrock, so he can visit AWS re:Post and take his question there. If the question later turns into a customer support inquiry that needs an official answer, the channel changes: for Claude in Amazon Bedrock, those inquiries go to AWS Support or to an AWS account manager.